**Type safety in a v1 TypeScript MCP server**

The mcp-builder skill in Anthropic's anthropics/skills repository includes a Node/TypeScript MCP Server Implementation Guide. It covers v1 of the Model Context Protocol (MCP) TypeScript SDK, `@modelcontextprotocol/sdk`, and is meant only for projects that already depend on v1. New servers are directed to a v2 guide.

The guide names seven TypeScript best practices. Strict mode is enabled in tsconfig.json, and the guide's own template sets `"strict": true`. Every data structure gets a clear interface. Proper types or `unknown` replace `any`. Zod schemas validate external data at runtime. Type guard functions handle complex type checks. Error handling always uses try-catch with proper error type checking. Optional chaining (`?.`) and nullish coalescing (`??`) provide null safety.

Zod is a library for runtime type validation. The recommended pattern writes one schema, derives the type from it, and parses each API response:

```typescript
const UserSchema = z.object({
  id: z.string(),
  name: z.string(),
  email: z.string().email(),
  team: z.string().optional(),
  active: z.boolean()
});

type User = z.infer<typeof UserSchema>;

async function getUser(id: string): Promise<User> {
  const data = await apiCall(`/users/${id}`);
  return UserSchema.parse(data);  // Runtime validation
}
```

The guide's bad counterpart declares `Promise<any>` and returns the result of the API call directly, which gives no type safety.

The function above also follows a second rule: network requests and I/O operations always use async/await. The guide prefers awaiting `axios.get` and then returning `response.data`, and it describes `.then()` promise chains as harder to read and maintain.